A security check can be bypassed by a path that never passes through it, and studying the check's own guard condition will not reveal that path. Finding it means listing the routes that arrive at the protected handler or resource, watching for ones gated by a configuration option, and consulting a list of interaction patterns such as fallback downgrade, where a compat or legacy option's path skips a strict check. The configuration interaction audit in the Claude Security plugin for Claude Code calls this checking the inverse route.